**We're on Amazon Bedrock and about to enable preinstalled programs for Claude Desktop SSH hosts. Anything Bedrock-specific to warn users about?**

One limitation applies: `/resume`. When the `sshHostProgramsPreinstalled` key is on, users on Amazon Bedrock can't use `/resume` to pick up a session that is saved on the SSH host.

The key, set to `true`, makes Claude Desktop run its remote server and Claude Code from the root-owned folder `/usr/libexec/claude-desktop-ssh` on a Linux host instead of uploading them to each user's home directory. It needs Claude Desktop 6.6395.0 or later, or 6.6395.1 or later on a Mac. If your Bedrock users depend on resuming host-saved sessions, plan for that loss before you turn the key on.